Once a user's Enterprise Admin Console sign-in has ended, retrying a Claude Code launch keeps failing until that user signs in again. The TypeScript Agent SDK reports this from v0.3.336 onward as `org_signin_ended` in `startup_failure_reason`, the result field (v0.3.274 or later) naming a startup refusal. The Cloud gateway has two values of its own in that field. A 403 response to the managed settings request sent to the gateway is `gateway_access_denied`, and a sign-in that the gateway ended is `gateway_signin_required`.